A board-game publisher wants a weekly digest of the oddest questions players ask its rules assistant. The developer's idea is to parse what Enterprise Frontier Safeguards (EFS, in beta on Claude Platform) already writes to the company's bucket, since the company owns that bucket.

Two kinds of data need to be told apart. Sealed Safety Data holds prompts, responses and model reasoning, encrypted in Anthropic's format. Your team can't read it, and owning the bucket doesn't change that, so a parser aimed at it will get nowhere. A Transcript is different: it is a readable copy of a prompt and response, meant for your team to read. Transcripts go to the bucket selected under **Safety Case and Transcript storage**. The developer should leave the Sealed Safety Data untouched and shouldn't write digest files into the bucket either.